`modernize-review`, the business-rule review command in the code-modernization plugin for Claude Code, ends by giving the person the next command. That command is:

```
/code-modernization:modernize-brief $system
```

Here `$system` is the name of the system. If the brief already exists and any rule changed, the person is told to run it again. When the plan is already approved, the next step is the brief's next build command instead.